**Input token growth in the Programmatic Tool Calling cookbook**

The Claude Cookbook tutorial on Programmatic Tool Calling (PTC), published November 24, 2025, includes a run of regular tool calling on the Claude API, written in Python with `claude-sonnet-4-6`. In regular tool calling, each tool invocation goes through the model. One response in that run requested eight `get_expenses` calls, one per engineer, and counted 2,473 input tokens. The next response, which came after those expense records had been returned, counted 51,744 input tokens. `get_expenses` is a mock tool that returns an employee's expense line items for a quarter.